**I just wrote my first custom subagent in Claude Code. How do I pick whether it asks before doing things, and what happens if I don't pick?**

Add a `permissionMode` field to the subagent's frontmatter. It takes the config name of a permission mode: `default` (Manual mode, also accepted as `manual`), `acceptEdits`, `auto`, `dontAsk`, `bypassPermissions` or `plan`.

```yaml
---
name: code-reviewer
description: Reviews code for quality and best practices
permissionMode: default
---
```

Without the field, the subagent inherits whatever permission mode your main conversation is using. Setting it is no guarantee either, because the main conversation's mode determines whether Claude Code honors your value. With the main conversation in `acceptEdits`, for instance, the subagent runs in `acceptEdits` no matter what its file says.